Olga writes a shared HTTP wrapper for her fintech team and has to decide which headers it should let callers set when they look up a service account's membership in a workspace.

Get Service Account Workspace Member, part of the Claude API's beta organization API, lists two headers, and both are optional. `anthropic-version` is a string, for example:

```
anthropic-version: 2026-10-21
```

`anthropic-beta` is an array of `AnthropicBeta` values. Olga's wrapper can therefore expose the first as an optional string and the second as an optional list, sending each only when a caller supplies it. Authentication is a separate matter and is required: requests to `GET /v1/organizations/workspaces/{workspace_id}/service_accounts/{service_account_id}` need an OAuth access token with the `org:admin` scope, and an Admin API key will not be accepted.